Est. Tax Impact is a column in the draft rebalance plan that the portfolio-rebalance-review skill of Claude for Financial Advisors has Claude produce. When a lot has no cost basis, the cell reads "— cost basis not available", and Claude is told never to put an estimate there. The rule extends to the plan's totals: any total that would need the missing figure says which rows it leaves out.